**Making Claude remember earlier turns in a Python chat interface**

A follow-up such as "What's in that file?" only works if Claude still has the turn in which the file was created. In the Python Agent SDK, that continuity comes from holding one connection open for the whole conversation: connect once, send each message on that connection, and disconnect after the last turn. The class providing this is `ClaudeSDKClient`.

```python
async def main():
    client = ClaudeSDKClient(ClaudeAgentOptions())
    await client.connect()
    for text in ["Create a file called hello.py", "What's in that file?"]:
        await client.query(text)
        async for message in client.receive_response():
            print(message)
    await client.disconnect()
```